A technical writer at a fintech company compiles a monthly changelog for internal tools and chases plugin authors over chat to learn what changed in each release.

List Plugin Versions in the Claude Plugins API (`GET /v1/organizations/plugins/{plugin_id}/versions`) gives him those details. It returns `data`, an array of PluginVersion objects, together with `next_page`, a token or null. In the documented example, a version includes these fields:

```json
{
  "id": "pluginver_01KaZmQpRsTuVwXyZ2b4c6d8",
  "type": "plugin_version",
  "plugin_id": "plugin_01JyHfbRkZvD1gW7oTqXc3Ne",
  "display_name": "Code Review Helper",
  "description": "Reviews pull requests against your team's conventions.",
  "manifest_version": "1.2.0",
  "release_notes": "Adds a review checklist for database migrations.",
  "reach": "contained",
  "created_at": "2026-03-14T09:26:53.589793Z"
}
```

The same example also has `created_by`, `components` and `content_scan`. For his changelog he takes `display_name`, `manifest_version`, `release_notes` and `created_at`. The Plugins API is offered only to Claude Enterprise organizations, not Claude Platform (Claude Console) organizations or those with HIPAA readiness enabled.